**An invoice parser meets an unfamiliar block**

A bookkeeping tool sends vendor invoices to Claude and extracts totals. Its parser was written on the assumption that everything in a reply is answer text. After the team starts having Claude reason through tricky invoices, the parser finds pieces of the response that it cannot classify.

Those pieces come from thinking. A Claude API response can contain thinking blocks, and it can also contain redacted thinking blocks. These are two distinct kinds of block, and a parser that knows only about answer text, or only about ordinary thinking blocks, is incomplete.

The fix is to look at what kind of block each piece is before processing it. The tool gives thinking blocks one branch and redacted thinking blocks another, and it reads invoice totals only from the answer itself.